# An annotated terminal session: the EFS storage stack in CloudFormation

One CloudFormation file creates the Amazon S3 bucket, KMS key, and IAM roles for customer-owned storage, the Enterprise Frontier Safeguards (EFS, in beta) feature that keeps Sealed Safety Data in your own cloud account. This session follows an AWS operator who works outside the Claude Console.

**What the operator receives.** An Organization Admin opened the **Connect storage** dialog in the Claude Console, stopped at **Create in AWS**, and sent over the file and the deploy command. The admin also saved both, since the Console no longer displays them once **Test setup** passes.

**First command.** The operator saves the file in an empty folder and runs this from there:

```bash
aws sts get-caller-identity
```

The output has to show the AWS account meant for the bucket. The operator checks this before deploying anything.

**Second command.** In the same terminal, the operator runs the deploy command exactly as the dialog showed it, with the values already filled in. The stack name in it has this form:

```text
anthropic-storage-<RoleDigest>
```

`RoleDigest` is a 20-character value that the command already contains. The operator's team usually gives stacks friendlier names, but this one stays unchanged, because the template refuses any other name.

**Success output.** A good deploy prints the following text and the stack's name:

```text
Successfully created/updated stack
```

**Last step.** The operator reports that the work in AWS is finished. Only then does the admin click **Test setup** in the dialog.